**Questions a new engineer asks about customer-held buckets in EFS**

*What does a platform actually configure?*
Three things make up the setup of a customer's own bucket and key under Enterprise Frontier Safeguards (EFS) on Claude Platform. Two are in the name: the bucket and the key. The remaining one is the linked workspace, a workspace tied to a single customer's user profile.

*How do I see which buckets a customer has registered?*
Call `GET /v1/organizations/external_storage`. External Storage is the Admin API's name for these buckets. The `user_profile_ids[]` filter takes up to 10 IDs, and an empty entry in it matches storage that the platform holds itself. In the Python SDK, the call sits under the `beta` namespace:

```python
client = anthropic.Anthropic()

storages = client.beta.organization.external_storage.list(
    user_profile_ids=["uprof_011CZkZCu8hGbp5mYRQgUmz9"],
)

for storage in storages:
    print(storage.id)
```

*Can the customer run the published Amazon S3 CloudFormation template or Terraform file?*
No. The published copies of those seven-role files exist for review, and they show each role's full policy. The customer runs only the file that comes from the **Connect storage** dialog box.

*The bucket is registered. Can I send a quick test through the linked workspace?*
That depends on the key. If the customer uses one, no request may go through the workspace until the key is attached, and a test request is no exception. The key can be attached in the request that attaches the bucket or in a later request.

*Will any existing linked workspace do?*
One on Legacy zero data retention (Legacy ZDR) will not, because EFS cannot be turned on there. That customer needs a new linked workspace, with their traffic moved over to it.